Claude Sonnet 5 does not offer mid-conversation system messages on Amazon Bedrock (`bedrock-runtime`). The feature lets a request add system instructions after the conversation is under way, and Bedrock exposes it through the InvokeModel API on select models. With an unsupported model, there are two ways forward: put the instructions in the top-level `system` field, or migrate to a model that supports the feature. Converse API users pass system instructions through that API's top-level `system` parameter and move to InvokeModel for mid-conversation ones.